**Questions and answers: limits and conditions on Claude Enterprise smart reports, surveys, and pooled budgets**

*Can every Claude Enterprise organization use these features?*
Anthropic's article of October 28, 2026 declared smart reports, in-app surveys, and pooled group budgets generally available for Claude Enterprise, with a caveat: availability varies by configuration. It named organizations with a HIPAA configuration or customer-managed encryption keys among those affected.

*May a smart report be used to assess an employee?*
No. A smart report analyzes a team's work in Claude, and Anthropic describes it as a help to admins in understanding adoption and informing investment planning. It states that the reports aren't for evaluating individual performance or making employment decisions.

*Do in-app surveys work with customer-managed encryption keys?*
They can be enabled for organizations that use such keys.

*When is survey data deleted?*
For an organization that sets one retention period for all data, both the surveys and their responses are deleted on that schedule.

*Does Anthropic look at surveys?*
Only as necessary to operate the service, because in-app surveys are treated as the customer's data.

*Does a pooled group budget replace member limits?*
It does not. The pooled budget is one monthly amount shared by a group, and member limits remain as a guardrail against unusually high use by one person. Each request counts toward both, and whichever is exhausted first stops the member.

*What can a member do after reaching a limit?*
They can request more from inside Claude. Admins receive the request for review.